### Can't I just rerun the odd ones?

**Asker:** I've run evals for years and keep only scores. When a number in my Claude eval looks strange, I rerun that case and watch it. Why bother storing everything?

**Answer:** A rerun is a new trial, while a saved trajectory shows the attempt that produced the strange number. Store, for each (case, rep), every message, tool call and result, and error, plus the grader's inputs and outputs. A surprising score can then be traced to one of two causes, a fact about the model or a bug in the eval, with no rerun needed. Saving full per-case trajectories is the single highest-leverage habit for making an eval debuggable.